**The batch object in the Message Batches API**

A Message Batch is a group of Messages requests that Claude Platform processes asynchronously. The batch has an object of its own, separate from the answers it produces. In the Anthropic Python SDK, the beta call `client.beta.messages.batches.retrieve(batch_id)` returns that object. Five of its fields make up a useful summary: `id` identifies the batch, `processing_status` says where it stands, and `created_at`, `ended_at` and `expires_at` are timestamps. The Claude Cookbook batch example, published October 8, 2024, prints these five values before it looks at any individual result.

That example's recorded run of four questions shows what the values look like:

| Field | Value in the recorded run |
|---|---|
| `id` | `msgbatch_01GgqTz9XzriGNHzTSGZsJJ8` |
| `processing_status` | `ended` |
| `created_at` | 2024-10-08 00:46:30.694748+00:00 |
| `ended_at` | 2024-10-08 00:46:47.283392+00:00 |
| `expires_at` | 2024-10-09 00:46:30.694748+00:00 |

Subtracting the timestamps gives two intervals. The expiry fell exactly 24 hours after creation. The batch ended about 17 seconds after it was created, and all four of its requests succeeded. These figures describe one run of one small batch.

The identifier started with the prefix `msgbatch_`, and it reappeared inside another field, `results_url`. While the status was `in_progress`, both `results_url` and `ended_at` were `None`. Once the status became `ended`, `results_url` followed the form `https://api.anthropic.com/v1/messages/batches/{batch_id}/results`, which in this run read:

```
https://api.anthropic.com/v1/messages/batches/msgbatch_01GgqTz9XzriGNHzTSGZsJJ8/results
```